On a build machine where `ANTHROPIC_API_KEY` or `ANTHROPIC_AUTH_TOKEN` is always exported, C# code can still decide which Claude API credential it uses. A client from the Anthropic C# SDK v13 (API version `2026-10-21`) that receives a credential in code uses that one and consults neither credential variables nor profiles on disk:

```csharp
AnthropicClient client = new() { AuthToken = token };
```

Asking for a specific profile by name also wins over those two variables. The call that returns that profile's credentials is `AnthropicCredentials.Resolve(profile: "name")`.